**Tunnels API endpoints for tunnels and tokens**

For MCP Tunnels (private beta), which connects Claude to private MCP servers, the Tunnels API on `https://api.anthropic.com` offers these operations:

- `POST /v1/tunnels` creates a tunnel, with the JSON body `{}`.
- `GET /v1/tunnels` lists tunnels.
- `POST /v1/tunnels/{id}/reveal_token` reveals the tunnel token.
- `POST /v1/tunnels/{id}/rotate_token` rotates the tunnel token.

```shell
curl -X POST https://api.anthropic.com/v1/tunnels \
  -H "Authorization: Bearer $API_TOKEN" \
  -H "anthropic-version: 2023-06-01" \
  -H "anthropic-beta: mcp-tunnels-2026-02-24" \
  -H "Content-Type: application/json" \
  -d '{}'
```